`schemars` names an optional Cargo feature (a part of a crate that you switch on by name) in the Anthropic Rust SDK. What it adds is JSON schemas derived from your own Rust types, for use with structured outputs on the Claude API. One command enables it:

```bash
cargo add anthropic --features schemars
```

The SDK is in beta, and minor releases before version 1.0 can include breaking changes.